Organization-wide scope is the default for List chats in the Compliance API for Claude Enterprise. When a request leaves out `user_ids[]`, the results include every chat that the Compliance Access Key covers, and no user lookup is needed beforehand. Adding `order_by=updated_at` sorts by last update time. This pairing is the recommended method for exporting chats and keeping the export current: a single paginated loop catches new chats, chats with new messages and chats deleted in claude.ai, for all users.